**Outlook closed halfway through my sign-out from the Claude add-in. Is the cleanup left half done? Also, does the add-in always catch an account switch?**

Claude for M365 retries. If the deletion of Claude for Outlook data at a sign-out or account switch is interrupted, the add-in tries again when a task pane next opens, up to five times.

An account switch, meaning a different Claude account opening Claude for Outlook, is not always caught. The add-in notices it only if the previous account was signed in on a version of the add-in that has this deletion behavior. If the previous account only used a version without it, the switch goes unnoticed.